**Q: What stops a commerce-agents agent from calling tools forever?**

A cap on tool rounds. The reference shopping and merchant agents in the GitHub repository anthropics/commerce-agents have a setting named `max_tool_iterations`, found in `commerce_common/config.py` (the full path is `commerce-common/commerce_common/config.py`). A round is one batch of tool calls within a turn, and the calls in a round run concurrently. Once the turn has gone through `max_tool_iterations` rounds, the runtime forces a round without tools. The limit is applied by the runtime itself, so it does not depend on an instruction written in the prompt.